A PandaDoc document or template can be laid out in HTML first, provided the HTML converts into content that can be edited. The PandaDoc plugin for Claude includes a skill that produces the HTML design, checks the conversion, and resolves all errors and warnings from the check before the document or template is created. The Claude marketplace listing calls it `pandadoc-html-design`.